**Which tab a browser action uses in the Claude API**

The active tab is where `get_page_text`, `find` and `form_input` run by default in the Claude API's beta browser toolset. To direct one of these actions at a specific tab, its input can name that tab. The field for doing so is optional, typed as a string or null, and called `tab_id`. The `find` input below leaves it out and so applies to the active tab.

```json
{ "query": "add to cart button" }
```